**Q: Python snippet for comparing token counts with and without my compaction summaries?**

Use the beta client of the Anthropic Python SDK, and pass the threshold compaction beta header along with the `compact_20260112` edit:

```python
client = anthropic.Anthropic()
messages = [{"role": "user", "content": "Help me build a website"}]
count_response = client.beta.messages.count_tokens(
    betas=["compact-2026-01-12"],
    model="claude-opus-5-6",
    messages=messages,
    context_management={"edits": [{"type": "compact_20260112"}]},
)
print(count_response.input_tokens)
print(count_response.context_management.original_input_tokens)
```

Two numbers come back. `input_tokens` gives the current count, with any `compaction` blocks (the summaries of older context) in `messages` applied. `context_management.original_input_tokens` gives the original count. Swap in your real conversation for `messages`. The call works with summaries that already exist and never generates a new one. Threshold compaction on the Claude API is in beta.